`MessageBatch` and `MessageBatchIndividualResponse` are Batch API classes in the Claude API Java SDK, and they share a home with the two parameter classes `BatchCreateParams` and `BatchResultsParams`. That home is `com.anthropic.models.messages.batches`, a dedicated subpackage beneath `com.anthropic.models.messages`. Each import therefore carries the extra `.batches` segment before the class name.

```java
import com.anthropic.models.messages.batches.BatchCreateParams;
import com.anthropic.models.messages.batches.BatchResultsParams;
import com.anthropic.models.messages.batches.MessageBatch;
import com.anthropic.models.messages.batches.MessageBatchIndividualResponse;
```